Joining a team that already runs its own Managed Agents server often raises the question of whom to ask for access. Check your Claude Console memberships first. When one of your organizations has been given access, signing in to the Claude Console and switching to that organization is the step to take. When none has it, the request for self-hosted Claude Managed Agents goes through the Anthropic account team that works with you.